Maven users who want Claude API access in their Java code need three values: a group ID, an artifact ID and a version. For the Anthropic Java SDK, the group is `com.anthropic`, the version shown here is `3.27.0`, and the artifact is called `anthropic-java`. All three go inside one `<dependency>` element.

```xml
<dependency>
    <groupId>com.anthropic</groupId>
    <artifactId>anthropic-java</artifactId>
    <version>3.27.0</version>
</dependency>
```